Tracking a renewal takes several kinds of data per contract. Identity is held in `counterparty`, `agreement` and `signed_date`; the term in `initial_term_end`, `current_term_end` and `renewal_mechanism`; notice in `notice_period_days`, `notice_method` and `transit_buffer_days`; deadlines in `cancel_by_calendar`, `cancel_by_effective`, `send_by_effective`, `cancel_by_roll_note` and `cancel_by_provenance`. Money and ownership use `price_on_renewal`, `annual_value` and `business_owner`. The rest are `clm_id`, `docusign_envelope`, `notes` and `status` (active, cancelled, renewed or lapsed). Together these make up an entry in the YAML register of renewal-tracker, a skill in Anthropic's claude-for-legal commercial-legal plugin.